`get_funding_summary_from_identifiers` is treated as the less reliable funding tool by the funding-digest skill, part of the partner-built S&P Global plugin in the anthropics/financial-services repository. If the summary tool throws errors or returns zeros, the skill directs Claude to fall back to `get_rounds_of_funding_from_identifiers`. It also states that the summary tool should never serve as the sole data source for a deal flow digest.